Three conditions together create an exfiltration path for an agent that reads the web: a prompt-injected page, a shell that is approved automatically, and open egress. The chat UI of the Chat SDK × Claude Managed Agents quickstart has nowhere to approve tool calls, so the shell is removed and briefs rely on web search, web fetch and file tools. Its `skill.md` recommends restoring the shell only with human approval in place, via a client that responds to `user.tool_confirmation` and this policy:

```ts
permission_policy: { type: "always_ask" }
```

The disabling entry, `configs: [{ name: "bash", enabled: false }]`, sits in `setup/create-agent.ts`.